Speed can matter in two ways when picking a model on Claude Platform. If latency is the sensitive factor and the volume of work is high, the fastest current model is the match, and that is Claude Haiku 5.5 (`claude-haiku-5-5`). If the tasks are everyday ones and the goal is the best blend of speed with intelligence, the match is Claude Sonnet 5.6 (`claude-sonnet-5-6`).